Taking a service account out of one workspace is a `DELETE` to `/v1/organizations/workspaces/{workspace_id}/service_accounts/{service_account_id}`, and in the Anthropic Rust SDK it yields `ServiceAccountRemoveResponse` from `remove(ServiceAccountRemoveParams)`. Reading that same workspace entry (`GET`) or changing it (`POST`) yields `BetaServiceAccountWorkspaceMember`, from `retrieve(ServiceAccountRetrieveParams)` and `update(ServiceAccountUpdateParams)` respectively. The beta resource that carries the three methods is `client.beta().organization().workspaces().service_accounts()`.

```rust
// remove_params: ServiceAccountRemoveParams -> ServiceAccountRemoveResponse
client.beta().organization().workspaces().service_accounts().remove(remove_params).await
```